Layer is a 25-person Norwegian agency and a Supermetrics customer. Using the Supermetrics Claude connector, it cut client reports from 10 hours of manual spreadsheet work to 20 minutes, and 17 of those minutes go into dropping the finished data into the client's Google Sheet. Annual media plans, once too time-consuming to build thoroughly, also became standard practice at Layer, because Claude pulls historical cross-channel results directly into the agency's templates. Anthropic's Supermetrics case study reports these results.